**Questions and answers: how trust works with Client ID Metadata Documents in MCP**

SEP-991, a Model Context Protocol (MCP) proposal created 2025-07-07, introduced Client ID Metadata Documents as a registration mechanism. An OAuth client identifies itself with an HTTPS URL, and that URL serves a JSON document of client metadata.

*How can a server trust a client it has never seen?*
It judges the client by the HTTPS domain hosting the metadata, by what the metadata says, and by domain reputation and security policies.

*What must the client arrange with each server beforehand?*
Nothing. The client does not have to know which servers it will meet. It hosts its metadata document, and its domain, not a prior registration, is what trust rests on.

*Does that mean that any client can get in?*
That depends on the server's policy. An open server can accept every HTTPS `client_id` to maximize interoperability, while a protected server can admit only trusted domains or particular clients.

*What happened to Dynamic Client Registration?*
Dynamic Client Registration (DCR) registers a client just in time by sending metadata to a register endpoint on the authorization server. SEP-991 changed its level to MAY and added Client ID Metadata Documents at the level of SHOULD. The authors' reason was that metadata documents make a better default when client and server have no prior relationship.

*Is SEP-991 the text to implement from?*
No. Its status is Final, and it preserves the design as accepted without later protocol changes. The current MCP specification and its changelog are authoritative.